An emergency department researcher sees a triage note recording a temperature of 98.6 °C and asks what limits an extraction would check vital signs against if her schema sets none. The clinical-note-extract skill in Anthropic's anthropics/healthcare GitHub repository uses default plausibility ranges when the schema omits `range`. For vital signs they are heart rate 20–300 bpm, systolic BP 40–300 mmHg, diastolic BP 20–200 mmHg, temperature 30–45 °C or 86–113 °F, and SpO2 40–100%. The skill describes these as sanity bounds, not normal ranges, and says a value outside them is almost certainly a unit or transcription error that should be flagged, not dropped. Her 98.6 °C lies well above the 45 °C limit, so it would be kept as written and flagged.